**Why fluent AI text and hallucinations share a cause**

Smooth prose and made-up details can look like opposite qualities, yet in generative AI they come from the same place. A search engine is the wrong comparison for such a model. An extremely sophisticated autocomplete is the better one, because the model continues text according to what tends to come next. That one property yields both the fluency and the hallucination, and Claude Academy's AI Capabilities and Limitations course calls it Next Token Prediction.